**Q: How can I check which model, tools and permission mode my containerized Agent SDK agent is really running with?**

Look at the first event of any turn. The Claude Agent SDK emits a SystemMessage with subtype `init` at the start of each turn, and the Python server in the Claude Cookbook's "Hosting your agent" notebook streams it to the caller. It reports `cwd`, `session_id`, `tools`, `mcp_servers`, `model`, `permissionMode`, `slash_commands`, `apiKeySource`, `claude_code_version`, `output_style`, `agents`, `skills` and `plugins`.

In the notebook's run, the message showed `"cwd": "/app"`, `"model": "claude-sonnet-4-6"`, `"permissionMode": "default"`, `"apiKeySource": "ANTHROPIC_API_KEY"` and `"output_style": "default"`, with empty lists for `mcp_servers` and `plugins`. The `tools` list included `Bash`, `Read`, `Edit`, `WebFetch` and `WebSearch`, among others.